Identical rates do not mean identical access. Claude Fable 5.1 and Claude Mythos 5.1 both list $10 per million base input tokens and $50 per million output tokens, and the Fable and Mythos rates also match at versions 5 and 5.2. The three Mythos models, however, are marked limited availability. An organization that wants one must be verified by Anthropic, and it starts by applying to whichever verification program fits its use case, such as the Cyber Verification Program. Anthropic calls this status limited access.